A successful API call doesn't prove that a migration to Claude Sonnet 5.6 is finished. Picture a support bot that ran with thinking off, displayed whatever came first in each response, and has now been moved to adaptive thinking. Its requests go through without an error from the Claude API, yet the bot can misbehave until its response-reading code is updated. The cause is that Claude Sonnet 5.6 can place `thinking` blocks at the start of a response.